Giving a new agent session the cleaned-up memory from a dream takes two steps in the Python SDK for Claude Managed Agents. Dreams, in research preview, write a reorganized memory store that is separate from their input. First the store's ID is read from the ended dream, and then it is passed in the `resources` list at session creation:

```python
output_store_id = next(
    output.memory_store_id for output in dream.outputs if output.type == "memory_store"
)

session = client.beta.sessions.create(
    agent=agent_id,
    environment_id=environment_id,
    resources=[
        {"type": "memory_store", "memory_store_id": output_store_id},
    ],
)
```

The ID comes from `dream.outputs`, and `client.beta.sessions.create` performs the attachment.